Solo founder Anton has nobody to look over his commits. He wants Claude Code to check recent changes and rank the problems, and he assumes that a helper without editing tools cannot touch his files.

The example `code-reviewer` subagent, a specialized assistant with its own context, fits the first wish:

```yaml
---
name: code-reviewer
description: Expert code review specialist. Proactively reviews code for quality, security, and maintainability. Use immediately after writing or modifying code.
tools: Read, Grep, Glob, Bash
model: inherit
---
```

Its instructions tell it to run git diff to see recent changes and focus on modified files. It sorts feedback into critical issues (must fix), warnings (should fix), and suggestions (consider improving), with specific examples of fixes.

Anton's assumption is wrong, though. The tool list omits Edit and Write, but this reviewer can still change files through Bash, so it is not read-only.